**Can `claude-opus-5-5` be followed by `claude-opus-4-8`?**

For a Claude Opus 5.6 request, yes, and the reason is that Claude Opus 5.6 itself permits both IDs. What Claude Opus 5.5 permits is irrelevant, because the Claude API measures every entry of a `fallbacks` list against the originally requested model and never against the previous entry. The answer changes if you lack access to one of the two models, since an inaccessible model counts as not permitted.